**Q: I'm going through the Lucid connector's tools for Claude. I believe there's one for importing a board from a URL, along with a few for integrations and general retrieval. Is that so?**

That's so. The Lucid connector's Claude marketplace listing includes six tools for import, integrations and retrieval:

```
import-claude-board-from-url
lucid_import_integration_cards
lucid_list_integrations
lucid_get_script_catalog
fetch
get_mcp_resource
```

The URL import you have in mind is `import-claude-board-from-url`, which is spelled with hyphens where the connector's other multiword tool names use underscores. Integrations are covered by `lucid_list_integrations` and `lucid_import_integration_cards`. The retrieval group consists of `lucid_get_script_catalog`, `fetch` and `get_mcp_resource`. Three of the six carry the `lucid_` prefix and three do not.